**`claude auth status` and Enterprise Admin Console sign-in expiry**

`claude auth status` began showing a date for an expiring Enterprise Admin Console sign-in in Claude Code 2.1.347, released December 14, 2026. The date is one of three forms of a warning that appears in the last 7 days before the sign-in expires. The other two are a message at startup and output on stderr when you run `claude -p`.

```
claude auth status
```